**Twenty threads are mid-request when the money runs out**

If 20 threads of a workflow run are working at the moment a Claude Managed Agents session (beta) hits its budget, each completes the model request it had begun. The run, which executes a program the agent wrote, can therefore exceed the budget by as many as 20 requests. All of the session's open runs pause. A client sees status `idle` with `requires_action` if a tool call is waiting as well, and otherwise `idle` with `budget_reached`.